For a machine-readable account of why Claude Code rejected a plugin option value sent on stdin, combine `--json` with `--values-stdin` on `claude plugin configure` (v2.1.285 or later). A rejected value then also produces an object on stdout that holds the `message` and, if one option caused the problem, that option's key under `option`. Both of these sit inside the object's `refused` field.

```bash
claude plugin configure formatter@my-marketplace --values-stdin --json < values.json
```